After a session has begun in the Claude Managed Agents beta, its system prompt cannot be rewritten and its model cannot be switched. The configured `system` field stays as it is until the session ends, and so does the model configuration together with any `inference_geo` pin. New system-level guidance can still reach the agent, for example a note that the project's priorities have shifted. It is appended between turns by sending a `system.message` event.